**Sign-in for Claude for Intune**

Claude for Intune, Anthropic's managed version of Claude for iOS for Enterprise plan organizations that use Microsoft Intune, accepts a single sign-in method. Employees select "Continue with Microsoft" and sign in with Microsoft. No other sign-in method is available in this app, so every employee who uses it needs to sign in that way.